**The submit button on a test page does nothing, and more screenshots won't explain why. Is there a better debugging path, and any catch?**

Enable `read_console` and `read_network`, two optional members of Claude's browser use tool (`browser_toolset_20260801`) that are off by default. They let Claude diagnose a misbehaving page without repeated screenshots: the console can reveal a script error behind an unresponsive button, and the network log can reveal a failed request behind a spinner.

The catch is what those logs hold. The page controls their entries, and they often contain secrets such as tokens in request URLs. Your executor (the application code that runs Claude's browser calls) should process entries before returning them: redact credential-like values you don't want in Claude's context, and truncate very long entries.